A mobile app engineer has several project folders and just got an ambiguous warning from Claude Code: an MCP (Model Context Protocol) server "may not have been saved". A teammate suggests opening the config file by hand, but Claude Code has a command for this check.

For either "may not have been saved" or "may not have been removed", the recovery is the same. First, check what is on disk:

```bash
claude mcp get <name>
```

If the server is missing after an add, she runs the same `claude mcp add` or `claude mcp add-json` command again. If it is still listed after a remove, she repeats `claude mcp remove`. Location matters for a `local`-scope server: local scope is per project, so `claude mcp get` has to run from the project directory that the server belongs to rather than from her home folder or another repository.